# Code review: flag mistakes in a Claude Code wrapper script

A teammate submitted this shell script for launching the Claude Code CLI. Each command has a problem that Claude Code reports as a command-line error.

```bash
# 1
claude --bg --print "Summarize the failing tests"

# 2
claude --print \
  --append-subagent-system-prompt "Be brief." \
  --append-subagent-system-prompt-file subagent.txt \
  "Review src/"

# 3
claude --agents agents.json

# 4
claude --print --json-schema "$SCHEMA" "List the modules"
```

**Command 1.** The flags `--bg` and `--print` cannot be used in the same invocation. Claude Code answers with `--bg and --print conflict`, so one of them has to go. Placement matters too: if Claude Code cannot work out whether `--bg` is intended as a flag or as text, it launches nothing and prints `Couldn't tell whether --bg is a flag or text here, so nothing was started`.

**Command 2.** Only one of the two subagent prompt flags is accepted. Supplying both yields `Error: Cannot use both --append-subagent-system-prompt and --append-subagent-system-prompt-file. Please use only one.` Keep either the inline text or the file.

**Command 3.** The value of `--agents` is normally a JSON object. A file path is allowed only when `--print` (short form `-p`) is also present, so this line fails with `Error: --agents takes a JSON object, or a file path only with --print (-p)`. Adding `-p` makes the path form legal:

```bash
claude -p --agents agents.json "Review src/"
```

Two further messages can still appear: `Error: --agents file not found` and `Error: Invalid --agents configuration:`.

**Command 4.** Whatever `$SCHEMA` holds must be a valid JSON Schema. If it is not, the result is `Error: --json-schema is not a valid JSON Schema`. Check the variable's contents before merging.